A fourth-grade teacher heard that Claude could draw on state standards while she plans lessons. She signed in through her district's new account, looked for the option, and found nothing. She filed a help desk ticket saying something was broken.

The default setup can explain this. Her district runs a Claude for Teachers organization, the free Claude Enterprise organization for US K-12 schools and districts, and in such an organization no connectors are on by default. What she wants is the Learning Commons connector, which comes with the offering and provides state standards, underlying learning components and progressions, and high-quality curricula. An admin has to choose, in Organization settings, which connectors teachers can reach. The help desk should route her ticket to that admin, who can enable the connector and also check her role, because roles control which connectors each teacher can use.